**Keeping conversation and connection state in a Python MCP chatbot**

Follow-up questions work only if the chatbot remembers what was said, so the Python client in the Model Context Protocol (MCP) tutorial "Build an MCP client" stores the conversation for Claude in a `messages` list. It also tracks the server connection (typed `Client | None`), a `tools` list and an `AsyncExitStack`. The Anthropic client is not built at startup. A property builds it the first time it is needed:

```python
@property
def anthropic(self) -> Anthropic:
    """Lazy-initialize Anthropic client when needed"""
    if self._anthropic is None:
        self._anthropic = Anthropic(api_key=os.getenv("ANTHROPIC_API_KEY"))
    return self._anthropic
```

All of this lives in the class `MCPClient`.